# How to Teach Claude Code's Auto Mode About Your Environment

Claude Code's auto mode uses a classifier, and the `autoMode.environment` entries are how that classifier learns which repos, buckets, and domains you trust. The `/auto-mode-setup` command is a guided way to produce those entries.

**Step 1: Start a session in your project.** The command bases its draft on your project and on your recent sessions in it, so run it from the project whose environment you want to describe. Anthropic's changelog states that it works on Amazon Bedrock, Google Cloud, and Microsoft Foundry. Sessions that run behind the Claude apps gateway are covered too, and so are sessions in which telemetry is turned off.

**Step 2: Run the command.**

```
/auto-mode-setup
```

**Step 3: Let it read and draft.** The guided setup reads the project and looks through your recent sessions there. It then drafts `autoMode.environment` entries from what it has read.

**Step 4: Look over the proposal.** The drafted entries are statements of trust. They name the repos, buckets, and domains that the classifier will be told you trust, so check that the list matches what you intend.

**Step 5: Accept the draft.** Once you accept, Claude Code writes the draft to this file:

```
~/.claude/settings.json
```

Because Claude Code does the writing after you accept, you do not need to compose the `autoMode.environment` entries by hand.